Three Claude features are on the roadmap of a sailing-school scheduling tool, and its developer wants one rule of thumb for where each should run, so that the debate does not repeat every sprint.

Claude in Microsoft Foundry has two hosting options, chosen when a deployment is configured, and each has a recommended use. Hosted on Azure, where the Anthropic-operated service runs on Azure infrastructure, is recommended for most workloads. Hosted on Anthropic, where it runs on Anthropic infrastructure, is recommended when a workload needs a model hosted only on Anthropic or a feature available only when hosted on Anthropic.

Her rule becomes two questions per feature. Does it need such a model? Does it need such a feature? Two noes mean Hosted on Azure. One yes means Hosted on Anthropic, with a limit attached: those deployments are Global Standard only, and US Data Zone Standard is unavailable.